Because no SDK wraps `auth.claude.com`, sign-in code talks to that host with HTTP requests it builds itself. In Python that means installing two packages and declaring a few constants:

```python
import httpx
from authlib.oauth2.rfc7636 import create_s256_code_challenge

AUTH = "https://auth.claude.com"
CLIENT_ID = "clid_01ABcDeFgHiJkLmNoPqRsTuV"  # from platform.claude.com
REDIRECT_URI = "https://app.example.com/claude/callback"
```

The client ID becomes available after you register your OAuth app. A function returning the client assertion (your identity provider's JWT) completes the setup. This is the shared starting code for Sign in with Claude, a Claude Platform beta.